Tomás spent an afternoon crafting a helpful summary of open tabs, with titles and hints, as the return value of his tab-listing method. The agent in his customer-support tool never seems to use any of it.

The browser toolset (`browser_toolset_20260801`, beta, Anthropic TypeScript SDK) does not show the model what `new_tab`, `switch_tab` and `list_tabs` return. For those three members, the model reads the `browser_state` block instead.

Tomás should put his effort into `browserState(ctx)`, the required constructor option through which his `BetaAbstractBrowserToolset20260801` subclass reports the browser. The SDK calls it after every call, and it must return every open tab:

```ts
const tabs = () =>
  backend.tabs().map((t) => ({ tab_id: t.id, title: t.title, url: t.url, active: t.active }));
```

Exactly one of those tabs must be marked `active`, and the flag must reflect the browser's real state.